Which values belong in the URL, and which in the body? Kenji, a backend developer at a game studio, asks this while writing a small helper that changes a moderation bot's role in a workspace. His draft puts every value into one JSON object.

The Claude API's Update Service Account Workspace Member endpoint (beta organization API) identifies its target through the path instead. It takes two path parameters, both strings. `workspace_id` is the ID of the workspace, and `service_account_id` is the ID of the service account whose role changes:

```
POST /v1/organizations/workspaces/{workspace_id}/service_accounts/{service_account_id}
```

Kenji's helper should therefore take both IDs, place the workspace ID first and the service account ID second in the URL, and send the new `workspace_role` in the body. The request must use an `org:admin` OAuth access token, because Admin API keys are refused.